Narrowing per-user cost for a Claude Enterprise organization is done with list filters, each capped at 100 values, on the legacy `GET /v1/organizations/analytics/user_cost_report`. Particular people are selected by tagged user ID in `user_ids[]`, and Slack channels in `slack_channel_ids[]`. Inference mode (`fast`, `standard`) goes in `speeds[]`, and context-window pricing tier (`0-200k`, `200k-1M`) goes in `context_windows[]`. Region (`global`, `us`, or `not_available` when none is set) belongs in `inference_geos[]`. Every model and product surface is covered unless `models[]` or `products[]` restricts them.